# How Claude Sonnet 5 behaves in long agentic runs

An agentic run is one in which the model works through a task over many steps, calling tools along the way. Claude Sonnet 5 leans further toward this style of work than Claude Sonnet 4.6 does. By default it picks up tools more readily, and it is quicker to run self-verification loops, meaning cycles in which it checks its own work.

Two settings change how much tool activity you see. The first is the effort parameter, which trades intelligence against token spend. In agentic search and in coding, Claude Sonnet 5 shows substantially more tool usage at `high` or `xhigh`. The second is thinking. Adaptive thinking is on by default on Claude Sonnet 5, and passing `thinking: {type: "disabled"}` turns it off. Once it is off, the model becomes less likely to call a tool or to consider running a search. An application that depends on tool calls while thinking is disabled should include an explicit nudge toward tool use in its system prompt.

Communication during a run is a related behavior. Throughout long agentic traces, Claude Sonnet 5 gives the user regular progress updates, and these are of higher quality. Some agent harnesses contain scaffolding that forces interim status messages, with an instruction like this one:

```text
After every 3 tool calls, summarize progress
```

If your harness includes such a rule, try taking it out when you run Claude Sonnet 5 and see what the model reports by itself.